Removing a whole paragraph as a tracked change in a Word file takes two things in the XML. Every run in it is wrapped in `<w:del>`, and the paragraph mark is deleted as well, using `<w:pPr><w:rPr><w:del w:id=".." w:author=".." w:date=".."/></w:rPr></w:pPr>`. The second part signals that the paragraph merges into the following one. Since the schema enforces the order of an rPr's children, that empty `<w:del/>` element has to be placed ahead of the others. Anthropic's docx skill spells out this handling of deleted paragraph marks for Claude.